**I assumed a newer result should simply overwrite the older one. After dropping an empty response, I did that to a progress update. Was that wrong?**

Yes, overwriting lost the update's output. With async tools on the Claude Messages API, omitting a response from `messages` leaves your last `user` message at the end, and it can hold only one result per call. If it contains a progress update (a late result with output from a call that's still running), build a replacement block with the output of both results. Give it the `status` of the new result, whether that result is running or final.

You don't need to scrub phrases like "so far" from the older output, because the API tells Claude what `status` a late result has.